**I've been writing my own editing scripts and noticed positions drift between runs. How does the docx skill handle that?**

It has Claude search the file again every time. The docx skill, an example in Anthropic's November 2025 article on creating Skills, tells Claude always to grep `word/document.xml`, the file holding the Word document's main contents, immediately before writing the script for each batch of tracked changes. The search verifies the text content, shows how the text is split across `<w:r>` run elements, and returns current line numbers. Repeating it matters because line numbers change after each script run, so numbers gathered for an earlier batch can no longer be relied on.